A developer of a tutoring agent on the Claude API tried trimming old tool output to slow her context growth, and it barely helped. Her sessions involve few tool calls. Most tokens come from the student's questions, the agent's explanations and reasoning, and agreements about what to study next.

Her workload calls for compaction, which summarizes the conversation and restarts from that summary. Compaction addresses the agent's own reasoning text, the user back-and-forth, and the decisions made over a session. It handles all context growth, whereas tool-result clearing targets only the bloat from tool use by dropping old, re-fetchable results.

The broader reach has a price: compaction costs inference, because the summarizer model has to run. She should allow for that extra model work when estimating a session's cost. The Claude API's first-party compaction triggers automatically at a token threshold.